**How to handle a 409 from the Claude API's beta External Storage endpoints**

External Storage is a bucket in an organization's own cloud account that has been registered with the Claude API. Two of its error codes arrive with HTTP status 409: `storage_already_registered` and `storage_changed_concurrently`. The codes `storage_verification_failed` and `unsupported_region` arrive with status 400 instead, so these steps do not apply to them.

1. **Read `error_code`.** The two 409 errors have different causes and different remedies.

2. **For `storage_already_registered`, look up the existing entry.** The organization has an undeleted External Storage for this bucket already. Send `GET /v1/organizations/external_storage` to list the organization's storage and locate it. The details type for this error is `BetaStorageAlreadyRegisteredErrorDetails`.

3. **For `storage_changed_concurrently`, find out which setting moved.** While your request was running, another request changed the same storage setting, and yours left the setting as it is. The details object, of type `BetaStorageChangedConcurrentlyErrorDetails`, has two members:
   - `error_code`, whose value is `"storage_changed_concurrently"`
   - `field`, a string naming the storage setting that changed

4. **Read the Workspace before trying again.** Check the setting named in `field` as it now stands.

5. **Resend only if the change is still wanted.** If you still want your original change after reading the Workspace, send the request again. Otherwise no further call is needed, since the refused request did not alter the setting.